Aiko keeps spare machines booted so that her developers' sessions begin quickly, but on quiet weekends some of them sit for two days without ever getting work.

In a Claude Code self-hosted environment (public beta, Team and Enterprise plans), these are standby runners, which the `spawn-runner` hook starts for pre-warming requests ahead of any specific session. The runner flag `--exit-if-unused-min` is meant for them: a standby that never takes a session exits after that many minutes. Her hook should pass it to standby runners, which it can identify by an empty `CLAUDE_RUNNER_SESSION_ID`:

```bash
--exit-if-unused-min 60
```

If she sets `--min-idle`, she gets a replacement for the exited standby unless it was surplus. For that reason the value should be well above her boot time.